**Tracking browser single sign-on for Claude for Intune**

A parent organization has a setting that enables browser single sign-on for Claude for Intune across every organization under it. When that setting changes, the Claude API's compliance activity feed, `GET /v1/compliance/activities`, reports a `parent_organization_settings_updated` activity. Inside its `updates` array, `previous_value` says whether the setting was on just before the change and `current_value` says whether it was on just after. Code should allow for either boolean being null or absent. The entry is recognized by its type, `claude_for_intune_browser_sso_enabled`.